**Q: I made a bundle in Claude Tag with our internal API credential, but how do I pick which Claude Code sessions actually get to use it?**

Each bundle has its own switches for this. A Claude Tag bundle is a named set of access, such as connectors and allowed domains, and a Claude Code session can use it only where the bundle applies. On claude.ai, go to **Organization settings > Claude Tag**, find the **Bundles** tab under **Claude's access**, and open the bundle. The switches under **Where it applies** decide its reach. The rule holds for sessions on self-hosted runners that use bundles through the self-hosted Agent Proxy, the public beta proxy that you run in your own network: a bundle that doesn't apply to a session gives that session nothing.